At a veterinary clinic, the appointment reminders are about to be drafted by Claude, and the developer needs the object through which every request is sent. He searches the package that holds the message types, finds nothing suitable, and begins writing his own HTTP wrapper as a stopgap.

The wrapper is unnecessary. The Claude API Java SDK ships two client types, `AnthropicClient` and `AnthropicOkHttpClient`, and keeps them apart from the request and response models. They live under the import prefixes `com.anthropic.client` and `com.anthropic.client.okhttp`:

```java
import com.anthropic.client.AnthropicClient;
import com.anthropic.client.okhttp.AnthropicOkHttpClient;
```

His search failed because SDK types are organized by package, and `com.anthropic.models.messages` contains non-beta request and response types such as `MessageCreateParams` and `Message`. Once the reminder service has a client, it reaches the non-beta endpoint with `client.messages()` and the beta endpoint with `client.beta().messages()`.